**Q: Quick one: curl command to fetch a local session's transcript from Anthropic's Compliance API?**

Send a GET request to the Retrieve local session messages endpoint:

```bash
curl https://api.anthropic.com/v1/compliance/apps/sessions/local/$LOCAL_SESSION_ID/messages \
    -H 'anthropic-version: 2026-10-21' \
    -H "Authorization: Bearer $ANTHROPIC_COMPLIANCE_API_KEY"
```

Set `LOCAL_SESSION_ID` to the ID of the session you want and `ANTHROPIC_COMPLIANCE_API_KEY` to your Compliance API key, which travels as a bearer token in the `Authorization` header. The `anthropic-version` header here is `2026-10-21`. With no query parameters, the call returns up to 100 messages, oldest first. If `next_page` in the response is not null, pass it as the `page` query parameter to read the rest of the transcript.